A developer setting up an iOS app on the Zoom Video SDK has five variables to account for, three required and two supplied at runtime. The required group holds the app key, the secret (needed on the server only) and the token endpoint:

```
ZOOM_VIDEO_SDK_KEY
ZOOM_VIDEO_SDK_SECRET
VIDEO_SDK_TOKEN_ENDPOINT
```

The runtime group holds the session name and the user's display name:

```
VIDEO_SDK_SESSION_NAME
VIDEO_SDK_USER_NAME
```

This split comes from the iOS environment variables reference in the video-sdk skill of the partner-built Zoom plugin, which is published in Anthropic's knowledge-work-plugins repository.